**Writing a reusable key module for several clouds**

A consultancy deploys Claude-based catalog assistants for bookshops on different clouds and wants one infrastructure module that marks each encryption key as belonging to the right client.

Customer-managed encryption keys (CMEK) define that mark: the key carries the Anthropic organization ID, which ties it to the organization. The module needs some branching:

- Depending on the key management service (KMS), the ID goes in a key policy condition, a label or a tag. Anthropic's setup page for each KMS shows where.
- On Claude Platform and Claude Enterprise, a key shared between organizations carries each organization's ID, so the module should accept a list.
- On Claude Platform on AWS, the key policy names the AWS account instead of the organization ID.